**A member published a plugin and we require review. Where do I sign off?**

*We set publishing to need review in our Claude Team organization. A colleague says she clicked Publish to org on her plugin. What's my move as Owner?*

Go to **Organization settings > Requests** and open her request. Select **Approve**, then confirm. That is the approval step for Claude Team and Enterprise organizations whose **Publishing** setting is **Requires review**, and it works the same way for skills and plugins. If your settings have one combined **Plugins & skills** page, use its **Requests** tab. To add the plugin for everyone after approval, find the published copy in **Organization settings > Plugins** and set its **Default access**.